# Reviewing a team's draft notes on Claude Code's `/code-review`

A teammate drafted onboarding notes for the `/code-review` command. Five lines need correction.

> "Running `/code-review` once sets up reviews for all our pull requests."

The command reviews changes in your own session when you run it. Automatic review of every pull request in a GitHub repository comes from Code Review, a managed service that an Owner or Claude Ship admin enables.

> "Type the target first, like `/code-review 1234 high`."

The target belongs after the effort level and any flags: `/code-review high 1234`. A pull request number, branch name, file path, or Git revision range will do. Add a warning that `ultra` makes Claude Code read that text differently.

> "With no target, a Graphite branch is compared with the default branch."

Claude Code v2.1.347 or later uses the parent branch when it detects a Graphite or git-town stack.

> "Pushing commits never changes what is reviewed."

Outside a detected stack, a review with no target on Claude Opus 5 at `medium` or `high` effort compares against the branch's upstream and skips what you already pushed there. With any other model or effort level, a fork that has a remote named `upstream` can be compared against that remote from v2.1.359, which skips commits already on it.

> "The review follows the `REVIEW.md` in my working copy."

It follows the root `REVIEW.md` from the `origin` remote's default branch as of your last fetch (v2.1.333 or later). With a commit range or no target, it also follows that branch's `REVIEW.md` files in most subdirectories with committed changes (v2.1.334 or later).